**Allowed network hosts** in Claude for Government, the list of hosts that tools in Claude Desktop and Claude Code may reach, accepts hostnames or wildcard patterns such as `*.example.com`. IP addresses and ports are not valid entries. Entries match by name, not by the address a name resolves to. The list holds up to 200 entries, and each hostname that **Add package registries** adds counts toward that total.